Two analysts at a retailer lost the company connection on the same morning. Ravi's Claude Code kept answering prompts, while Ingrid's wouldn't start, and their administrator couldn't explain the difference.

Both outcomes are expected when Claude Code in the terminal can't use the gateway or base URL from the Enterprise Admin Console. The session then uses the provider and credentials set on the computer. Ravi's laptop had `ANTHROPIC_BASE_URL` set to the gateway's address, and even in that case the credentials can be his own Claude login or API key.

Nothing on Ingrid's computer set a provider, so Claude Code didn't start. In that case it doesn't send prompts to the Anthropic API with her own login or key. The administrator can find the setting that blocks the connection with `/status` in Claude Code.